About 37% less CPU usage while responses stream is the reduction that the Claude Code changelog reports for one of its releases. The changelog attributes the saving to coalescing text updates to 100ms during streaming. The release of Anthropic's agentic coding tool that carried this change was Claude Code 2.1.191.